A tool version that works with today's Claude model may not work with a newer one, because older versions of the Claude API code execution tool have no compatibility guarantee with newer models. The recommended steps at model adoption are to confirm version support and to choose the newest tool version the integration can use. Integrations whose code execution is Python only are on `code_execution_20250522`, which can be upgraded to the latest version.